The Design stage of Anthropic's "The AI-native SDLC playbook" (August 21, 2026) treats governance as part of writing the spec. Live policy is read and applied while the spec is drafted, with the organization's skills, which hold policies such as brand, security, compliance and UX rules, acting as constraints. This replaces discovering policy problems in a review weeks later. Version control logs the spec, the prompt that produced it and the skill versions in force. The product owner signs off the spec and routes flagged concerns to the named policy owners.